**Time and money on Claude Platform: three levers that affect waiting**

"Speed" can mean the delay before a response starts, the length of a whole agent run, or the turnaround of a job. A different lever touches each, and each has its own price.

The delay before a response starts is time to first token. Message threads, in beta, lower it by ending the resending of the conversation for as long as a thread lasts. Cost stays where it was, since the model still reads the entire conversation. For that reason `cache_control`, which prompt caching relies on, belongs on every request inside a thread too. Threads also restrict context management: compaction on demand and most context editing are unsupported. One form of threshold compaction is accepted on the Claude API, Claude Platform on AWS, and Claude in Microsoft Foundry.

The length of an agent run responds to an elapsed-time clock. Tell the model that time matters and show it how much time has elapsed. Runs took 7% to 47% less time in Anthropic's internal, directional tests, and scores fell by a few points. This is a tradeoff, suitable when finishing sooner is worth a small loss in quality.

Job turnaround can be spent to save money. Batch processing costs 50% less and leaves output quality unchanged, but it gives up latency for the discount. It fits only work that can wait up to 24 hours, such as a weekly classification of archived tickets.